Claude Desktop starts in standard mode when nothing in its managed configuration requests third-party (3P) mode. A request can come from more than one place: a key such as `bootstrapUrl` (the bootstrap config URL) can ask for third-party mode even when no inference backend has been chosen. Standard mode therefore results from two conditions together: no such other key asks for third-party mode, and `inferenceProvider`, the backend-selection key, has no value.